Downloading a Zoom Phone recording and downloading its transcript call for two different OAuth scopes. The recording endpoint, "Download a phone recording", is listed with `phone:read:call_recording`. That scope is not listed for the transcript endpoint, which has one of its own in the granular scopes reference of the Zoom plugin for Claude. "Download a phone recording transcript" appears there with these forms:

```
phone:read:recording_transcript
phone:read:recording_transcript:admin
phone:read:recording_transcript:master
```